**When a site goes quiet during a fetch in Claude Code**

A site that sends nothing used to hold up a Claude Code web fetch for a minute or longer. The December 3, 2026 release, Claude Code 2.1.336, cut that wait to 30 seconds without data, after which the WebFetch tool stops trying. Someone who wants a different cutoff, or none at all, sets one environment variable. Zero disables the cutoff entirely, as in this command:

```bash
CLAUDE_CODE_WEBFETCH_SILENCE_MS=0 claude
```

The variable that governs this silence limit is `CLAUDE_CODE_WEBFETCH_SILENCE_MS`.